**First time on Bedrock. My app uses Claude Haiku 4.5 and Claude Opus 4.5 via `bedrock-runtime`. Can I show users a live "working on…" line while they wait?**

Possibly, but plan a fallback. The feature is thinking titles, short status lines that stream from the Messages API while Claude thinks. On Amazon Bedrock's `bedrock-runtime` endpoint, Claude Haiku 4.5 and Claude Opus 4.5 have beta support, as do Claude Opus 4.6 and Claude Sonnet 4.6.

All four carry the same caveat: Claude 4.6 and earlier models on this endpoint might reject the required `thinking-display-titles-2026-12-01` header with a 400 error. If that happens, omit the header and choose a `thinking.display` value other than `"titles"`, because `"titles"` without the header also returns a 400 error.